**`ConfigChange` hooks and exit code 2**

`ConfigChange` is a Claude Code hook event that can block. When a `ConfigChange` hook exits with code 2, the code hooks use to say "stop, don't do this," Claude Code blocks the reload that follows the configuration change. One exception applies: for `policy_settings`, exit code 2 doesn't block the reload.